# Anthropic-hosted or self-hosted: network questions about Claude Tag

Channel sessions of Claude Tag (Claude in Slack) run either in an Anthropic-hosted environment or in a self-hosted environment, where runners sit inside your network. Agent Proxy is the network layer between a session's sandbox and external hosts.

**What can an Anthropic-hosted session reach by default?**
Only what has been allowed. Outbound traffic is default-deny, apart from GitHub API requests and git operations. A host becomes reachable when a credential's allowed websites include it, when an allowed domain that applies to the channel covers it, or when the network access setting of the environment running the scope's sessions permits it.

**Why is GitHub traffic set apart?**
In an Anthropic-hosted environment it uses a dedicated GitHub proxy, which holds the GitHub credential outside the sandbox and adds its own push and GraphQL restrictions. Allowed websites, allowed domains, and the environment's network access setting have no say over those requests and operations, so editing them doesn't change what the GitHub proxy permits.

**Our service has a private address. Which setup connects to it?**
A self-hosted Agent Proxy connects to private address ranges. An Anthropic-hosted environment keeps private and internal network addresses blocked.

**Does the self-hosted proxy refuse anything?**
Yes. Session requests to link-local addresses and to known cloud metadata addresses are refused. Cloud metadata endpoints are blocked on the Anthropic-hosted side as well.

**What else changes when self-hosting?**
Claude can use the connectors an admin adds only through a self-hosted Agent Proxy, and federated connections need an Anthropic-hosted environment. Each self-hosted session should get its own container, because sessions that share a container or disk can read and change each other's local copies of transcripts and memory.